**Refusal dashboard undercounts Managed Agents turns**

*Our metric increments when `stop_reason.type` is `"refusal"` on idle events. Reviewers keep finding declined turns that it missed. What's wrong?*

The metric reads only one of the two fields that matter. In Managed Agents (beta), a refused turn ends with a `session.status_idle` event, and on that event `stop_reason.type` can be `"end_turn"` even though the turn was refused. Those are the turns your counter skips.

Add `stop_details.type` to the condition and count the turn when either field is `"refusal"`. Don't swap one check for the other: `stop_details` can be `null` on a refused turn, so the `stop_reason.type` test that you already have is still needed. An event with `stop_reason.type` `"end_turn"` and `stop_details.type` `"refusal"` belongs in the refused count.